**How do I stop developers from re-enabling Bypass permissions or Auto mode in Claude Desktop? Could they get around it by connecting over SSH to a server with looser settings?**

Set the keys in managed settings, which override project and user settings, so users can't override them:

```json
{
  "permissions": { "disableBypassPermissionsMode": "disable" },
  "disableAutoMode": "disable"
}
```

`permissions.disableBypassPermissionsMode` prevents users from enabling Bypass permissions mode, and `disableAutoMode` makes Auto mode unavailable in the mode selector. `disableAutoMode` is also accepted under `permissions`.

A looser remote host doesn't bring the mode back. If either key is set in the managed settings in force on the local machine, a Claude Desktop SSH session's mode selector doesn't offer that mode, whatever the remote host sets.